Origin pinning is a check that Claude Desktop applies to responses from a bootstrap server, the HTTPS endpoint an organization hosts to return each user's configuration as JSON. It is active when no `bootstrapOidc` is set, which means device-code or request-headers mode. Under it, `inferenceGatewayBaseUrl`, `inferenceVertexBaseUrl`, `inferenceBedrockBaseUrl`, and `inferenceFoundryBaseUrl` must share the origin of `bootstrapUrl`, or the app ignores the key. No other keys are pinned. A response can still pick the inference provider, the account that receives requests, and MCP servers on other hosts, so protect the bootstrap server in every mode.